`web_search` and `web_fetch` in Claude Managed Agents differ on paths in their domain lists. A `web_fetch` entry cannot include a path. A `web_search` entry may end in a path suffix, provided it has no spaces, `?`, `#`, or any of `$ , | ^ !`. The search provider matches that suffix as a URL pattern, so plain hostnames are the better default.

```json
{
  "type": "web_search",
  "name": "web_search",
  "enabled": true,
  "allowed_domains": ["example.com/blog"]
}
```